**Q: I own the client and UI side of our Claude API app. Before we migrate to Claude Fable 5, is there anything for me to do, or is it all prompt work?**

Some of it is yours, because Claude Fable 5 turns run long. Hard requests at higher effort settings can last many minutes, and autonomous runs can last hours. Adjust three things before the migration:

1. Client timeouts
2. Streaming
3. User-facing progress indicators

Then look at the harness, the code that launches and supervises runs. If it blocks while waiting for a result, consider restructuring it to check on runs asynchronously. Scheduled jobs are one way to do that.